**Joining a Meeting with the Electron Meeting SDK: The Zoom Plugin's Sequence**

Anthropic's knowledge-work-plugins GitHub repository includes a partner-built Zoom plugin, a Claude plugin for planning, building, and debugging Zoom integrations. Among its examples for the Electron Meeting SDK is one titled Join Meeting Pattern, which describes in five steps how an app gets into a Zoom meeting.

The first step is gathering inputs: the meeting number, the display name, and the passcode/credential strategy. The second is making sure that SDK auth has completed. The third is the call itself, made to the join/start meeting API via the meeting service. In the fourth step the app waits for in-meeting callbacks. In the fifth it initializes the required controllers.

Two of these steps set conditions on what follows them. Authentication comes before the call, so the app does not ask the meeting service to join or start a meeting until SDK auth is complete. Waiting comes before controller setup, so once the join/start call has been made, the app holds for the in-meeting callbacks and only then brings up its controllers.

The pattern names five controllers: audio, video, chat, share and participants. Its wording is "Initialize required controllers", which means the app sets up the ones it needs from that list. The step sits last in the flow, after the inputs are collected, authentication is finished, the API call is made and the callbacks have come in.